The Maven Bio connector, a life sciences data plugin in the Claude marketplace, supports discovery by criteria: a user describes the characteristics wanted instead of naming a specific drug or company. Its listing offers two example queries, "Phase 3 KRAS G12C inhibitors" and "public oncology companies with late-stage pipelines." The first describes a class of drugs at a given phase, and the second describes a group of companies.